**Q: I set a spend cap on our organization in Claude for Government, so that's what limits how much each person can spend, right?**

Per-person limits come from a different setting. In Claude for Government, seat tiers set each person's spend limits. The spend cap that you entered is an optional setting given to an organization, offered in the **Seats and spend caps** step of the tenant setup wizard and adjustable later from the tenant Billing page.

Seat tiers have their own **Seat tiers** step. It appears in the tenant setup wizard when the tenant has one active organization. With more than one, each organization's owner completes it in their own organization setup wizard.